A plugin named in a marketplace listing may fail to be added after an upload to the **Plugins** card in Claude for Government. One cause is that the entry refers to a plugin hosted elsewhere, and such entries are skipped because the files must be in the uploaded file itself. The expected layout gives each plugin its own subdirectory, referenced by the listing. An upload built that way is a marketplace archive, and the administrator picks which of its plugins to add.